Someone triaging a failing Zoom integration with the Zoom plugin for Claude is meant to receive a response covering five things. It names the layer most likely to be at fault, gives hypotheses in ranked order, sets out targeted steps for a fix, supplies a checklist for verification, and links to relevant skills. This five-part format is the output defined by the plugin's `/debug-zoom` skill in the anthropics/knowledge-work-plugins repository.